Six elements make up a properly formatted opening page for an equity research initiation report: the header reading "INITIATING COVERAGE", then a rating box, analyst info, chart, bullets and table. Generic bullet text is not accepted there, since each bullet needs a bold header and specific data. The format is described as exact and institutional, and it is a success criterion in the Task 5 (Report Assembly) reference of Anthropic's initiating-coverage skill in the anthropics/financial-services repository.